**Q: Will `ant auth login` prompt for a password in the terminal? And where does the workspace get decided?**

The command opens your browser, and the sign-in continues there:

```bash
ant auth login
```

The first time you sign in, you choose an organization if you belong to more than one, and after that you choose a workspace. Claude's `ant` CLI then saves an access token on your computer for the workspace you selected. That token is short-lived, covers that one workspace, and identifies you as the caller to the Claude API. The CLI's authentication options also cover switching workspaces or organizations later and signing in on a computer that has no browser.